**Two events that clear a local edit in a `read_only` store**

A `read_only` memory store's directory in a Claude Managed Agents self-hosted sandbox (beta) can hold a file that `bash`, a custom tool or an MCP server altered. That altered file remains until one of two events occurs. In the first, the same memory gets a new version in the store, and the worker (the process that syncs stores on your host) overwrites the file with it at the next sync. In the second, the worker finishes with the session and removes the whole directory.